**Haiku or Opus 4.8 on Anthropic-managed Google Cloud**

*We run Claude Haiku 5.5 and Claude Opus 4.8 on Claude Models on Google Cloud (Anthropic managed). Can both take system instructions mid-conversation, including in Managed Agents?*

Both can. That platform shares one model list with the Claude API, and the list is identical for the Messages API (an appended `role: "system"` message) and Managed Agents (a `system.message` event):

- Claude Fable 5.2, Claude Fable 5.1, Claude Fable 5
- Claude Mythos 5.2, Claude Mythos 5.1, Claude Mythos 5
- Claude Opus 5.6, Claude Opus 5.5, Claude Opus 5, Claude Opus 4.8
- Claude Sonnet 5.6, Claude Sonnet 5.5
- Claude Haiku 5.5

For a model outside this list, migrate or use the top-level `system` field.